Training budgets are tight for a team lead whose developers spend most of the day typing commands in a terminal. Before introducing an AI coding assistant, he asks how much teaching it would need and whether it would disturb the setups people already have.

Classmethod, a Japanese cloud integrator, addressed both points about Claude Code. "It has a low learning curve as a CLI tool," the company said, CLI meaning command-line interface. It also noted seamless integration with its existing development environments.

The reason lies in the tool's design. Because Claude Code is a command-line interface, Anthropic's customer story described the learning curve as virtually zero for developers already comfortable with terminal workflows. That condition matters: the claim covers terminal users like this lead's team, and the story made no such statement about other developers.